Letting researchers keep their scientific work next to their other projects and tools in Claude was the change Anthropic described on December 15, 2026. Until then, the research product had run as its own standalone app. The announcement said it would move into Claude on web and desktop and bring its core features along. That product is Claude Science.